A vice president of engineering has two items on his plan for the year: set up large-scale software building with AI, and get the company's AI agents shipped and running in production.

The Claude Marketplace, where Anthropic's partners sell Claude-powered software, lists a product for each. Grok Build's listing pitches it this way: "Build your AI software factory with the platform trusted by the world’s most demanding engineering organizations." Datadog Agent Observability's listing says: "Ship and run production-grade AI agents with confidence across your entire app stack." These descriptions are the listings' own claims. He can review both at claude.com/marketplace, which says partner tools can count toward an existing Anthropic commitment.